The lawyers on Omar's team spend their day in Slack and will not look in a folder for the weekly launch memo. Omar, a workflow engineer, has to get it to them.

Launch Radar, the Claude Managed Agent template in anthropics/claude-for-legal, writes its memo to `./out/` by default. The README offers two ways to post to Slack, either instead of that folder or in addition to it. In the first, Omar adds a Slack MCP connector to the cookbook and updates `memo-writer`, the worker that writes the memo, to post after writing. In the second, his orchestration layer picks up `./out/launch-radar-<date>.md` and forwards it.

Forwarding the file from the orchestration layer keeps delivery out of the agent, which makes testing easier. The README leaves the choice to the team: "pick whichever fits your ops story."